**Q: My Managed Agents event stream closed with no error in the middle of a long tool call. I treated that as "done" and lost the rest of the turn. Bug?**

It's expected behavior, and a closed stream doesn't mean the turn has finished. A Claude Managed Agents session stream can drop, and the server can also end it without any error after several minutes with no event. One long-running call is a typical situation where that happens.

A client for a session with async tools, where the agent keeps working while calls run, should reconnect and keep reconnecting until the turn is over. After reconnecting, read the session's event history to pick up whatever you missed while disconnected.